**Q: The tier form has a five-hour limit and a seven-day limit. Do I pick one? Is it a pool for the whole team?**

You don't choose between them, and they aren't pooled. On a self-managed seat tier in Claude for government (a tier your organization creates), both limits are dollar amounts that apply to each user on the tier.

The **Five-hour spend limit** caps what a user can spend in a 5-hour window, and the **Seven-day spend limit** does the same for a 7-day window. They apply at the same time, so whichever one a user reaches first stops that user. Further requests are refused until the limit resets. Someone with room left in the 7-day window can therefore still be stopped by the 5-hour limit.